**I expected `invalid_grant` when I swapped the claim name in Keycloak's client profile, but the self-hosted Claude Managed Agents log shows `invalid_request`. Wrong error?**

It's the right one. The profile's `jwt-claim-enforcer` executor normally requires the claim `platform`. For this test you replace that name with one that grants lack, such as `platform_test`, and have the test agent call a tool. The session's deployment log must then have an `answer` of `invalid_request`. The test that expects `invalid_grant` is a different one, the **Custom audience mapping** change.

Set the claim name back to `platform` and confirm that the same call works. Each call takes a new session and a vault credential with every scope, and the swap can stop any agent.